Values you already set in your Claude organization account are not replaced when your personal account migrates into a Team or Enterprise workspace. Notification preferences, tool settings, consents, and Claude Code memory come over only where the organization account has no values of its own. What Claude remembered from your chats and projects depends on the organization instead: with memory turned off none of it transfers, and other organization settings may hold some of it back.